**Customers ignore our web form's dropdowns and write long, rambling paragraphs. Is Claude or a classic ML classifier better for routing that?**

Complex, unstructured text like that points toward Claude. Traditional machine learning (ML) models often struggle with unstructured data, and they require extensive feature engineering, which is the work of turning raw input into structured signals that a model can use.

Claude's language understanding lets it classify a ticket accurately from its content and context. It doesn't rely on strict ontological structures, meaning rigid formal schemes of categories and relationships. A paragraph in which a customer slowly works around to saying that an order needs to be returned is the kind of input where this difference favors using the Claude API for ticket classification.